**Q: Is there a limit on how many Claude Code subagents run at once? I thought a single prompt could launch as many as it liked.**

There has been a limit since Claude Code 2.1.217 (July 21, 2026). That release added a cap on concurrently running subagents, with a default of 20, so that one message can't fan out into an unbounded number of background agents. You can override the default with the environment variable `CLAUDE_CODE_MAX_CONCURRENT_SUBAGENTS`. This cap counts subagents running at the same time. How deeply subagents may nest is a separate control, `CLAUDE_CODE_MAX_SUBAGENT_SPAWN_DEPTH`.